**Q: We have a Slack channel that goes silent for long stretches. I want Claude Tag to keep following it anyway. Possible?**

Yes, with the `always_awake` reply mode (**Always awake** in claude.ai). The Claude Tag API, a beta for Claude Enterprise organizations only, has two modes in which Claude reads the channel and replies when it can help. Under `automatic` (**Respond automatically**), Claude can stop reading a channel on its own when that channel is quiet or busy. Under `always_awake` it acts the same way otherwise but doesn't stop reading on its own.

```json
{"settings": {"reply_mode": {"type": "always_awake"}}}
```

`always_awake` might not be available in a given channel, so check the result of your request.